**Updates on Linux workstations**

A systems administrator at a research lab had **Block automatic updates** turned on in Claude for Government, and Claude Desktop on her Linux workstations still received a new version.

On Linux the app does not download or install its own updates. With the standard installer, apt installs them. With the offline installer, the agency delivers each new version. Neither the **Block automatic updates** setting nor the `disableAutoUpdates` key changes these updates.

Used together, the two stop something narrower: the app's own check of Anthropic's update hosts for a new version. The key goes in `/etc/claude-desktop/managed-settings.json` as a native JSON value:

```json
{
  "bootstrapUrl": "https://<claude-for-government-host>/gateway-api/user/bootstrap",
  "disableDeploymentModeChooser": true,
  "disableAutoUpdates": true
}
```

On Claude Desktop 4.16336.0 or later the file also needs `"deploymentMode": "3p"`, which earlier versions treat as an error. To hold devices on agency-distributed versions, she follows the Auto-updates guidance in the Claude Desktop documentation.